A platform team generates configuration from scripts and would sooner emit structured YAML than Markdown headers when describing tests for their Claude Code plugin. They also need tests that refer to other files.

`claude plugin eval` (Claude Code v2.1.269 or later) accepts `case.yaml` as an alternative or companion to `prompt.md`. It describes the case in YAML and adds the fields that point at other files. It requires `schema_version: "1.1"` and `name`.

Placement matters. `description`, `tags`, `plugins`, `runs`, and `expected_outcome` go at the top level. `model`, `max_turns`, `timeout_seconds`, `allowed_tools`, `disallowed_tools`, `append_system_prompt`, and `env` go under `execution:`.

```yaml
schema_version: "1.1"
name: deploy-checklist
tags: [deploy]
runs: 5
execution:
  max_turns: 30
  timeout_seconds: 600
  allowed_tools: [Read, Glob, Grep, Skill]
```

This example still needs a prompt and at least one grader, supplied here by `prompt.md` and `graders/`.